**Getting a memo with redlines and an approver**

To learn where a contract departs from a team's playbook, counsel can request a memo that goes through each deviation in turn, supplies specific redline language and names an approver. The Commercial Counsel plugin (`commercial-legal`, in Anthropic's claude-for-legal GitHub repository) produces that memo, as a draft that a lawyer reviews, when its review command is given a contract file. With a file called `vendor-msa.pdf`, the call is:

```
/commercial-legal:review vendor-msa.pdf
```